Suppose a Rust service generates a PDF at runtime and wants Claude to read it without first writing it to disk. The Files API in the Anthropic Rust SDK accepts the data directly, given a filename to go with the bytes. The service sets the type with `.content_type("application/pdf")`, just as it would for an upload built from a path, and passes the value to `client.files().upload(...)`. The constructor for this case is `Upload::from_bytes`:

```rust
Upload::from_bytes(bytes, "summary.pdf")
```